An absent list and an empty list mean different things to a client that parses Claude Code's control protocol without going through the TypeScript Agent SDK. Empty means that the process has no permission request waiting to be resolved. Absent points to a CLI older than v2.1.268, which could omit the field, so it doesn't show that nothing is waiting. Starting with v2.1.268, the wrapper of every successful `initialize` response includes the array, whose name is `pending_permission_requests`.